**`name` in Update Federation Issuer**

`name` is an optional body parameter of the Claude API's Update Federation Issuer endpoint, which edits a registered external OIDC identity provider. Setting it replaces the issuer's slug identifier. A slug consists of lowercase letters, digits and hyphens, with a length of 1 to 255 characters. It must be unique within the organization, and a duplicate name returns HTTP 409.

```json
{"name": "github-actions"}
```